# Two consoles with similar names

Teams that run self-hosted Claude Managed Agents meet two web interfaces called a console, and the two are separate.

The first is the **Claude Console** at platform.claude.com. The second is the **console on your server**, a webpage that a self-hosted Claude Managed Agents server delivers from the address where it also answers API calls. A server whose API is at `https://cma.example.com` has its console at `https://cma.example.com/`.

| Question | Answer for the console on your server |
| --- | --- |
| Is it the Claude Console? | No. |
| What does it show? | Only what is on that server. |
| What can be done in it? | Create agents, run sessions, and manage environments, credential vaults, memory stores, and skills. |
| Is an SDK or CLI needed? | No, a browser is enough. |

The server's console comes with the server, so obtaining it begins with obtaining the product. To request access to self-hosted Claude Managed Agents, contact your Anthropic account team.

"Only what is on that server" is an upper limit, and a given person may see less than that, because the signed-in role narrows the view. Consider a developer who follows the quickstart, which creates its agent and session with the server API key, and then signs in to the server's console with the `developer` role. The quickstart's agent and session are absent from that developer's lists. Agents and sessions created with the server API key are visible in the console to administrators alone, so an administrator is the person who can find them there.